Retrieving, updating or deleting a memory means passing its ID. A memory is a text document kept at a path within a memory store, and although the path can change, the ID does not change with it. These IDs have the form `mem_...`. In the Anthropic Terraform provider, the resource that models such a document is `anthropic_beta_bedrock_memory`, and it reports the ID in its read-only `id` attribute.